DocuSign envelopes that sit unsigned for more than a few days get flagged in an owner's snapshot, as long as DocuSign is connected, and a connected Zoho Desk shows open tickets and escalations. The snapshot also gathers urgent internal signals (Slack, Teams or RingEx Chat), urgent threads, complaints and time-sensitive requests (Gmail or Microsoft 365), this week's and the next 7 days' meetings, deadlines and events (Google Calendar), and HubSpot's pipeline by stage, moved, closed or cold deals, and new leads. Anthropic's small-business plugin does this through its business-pulse skill.